"Is new monitoring software going to appear on my laptop by itself?" a staff accountant asks the help desk, after hearing that security teams can now watch the code that Claude runs on employee computers. The technician who takes the ticket wants to give an exact reply.

The feature is the Claude Cowork EDR sensor beta, announced by Anthropic on November 2, 2026. EDR stands for endpoint detection and response, and the beta lets admins run such a sensor inside the virtual machine where Claude Cowork runs code on the user's computer. Nothing is installed until IT deploys a supported vendor's sensor through MDM (mobile device management).

The technician can tell the accountant that the beta installs nothing on its own. A sensor arrives only when the IT department deploys it through MDM, and it must come from a supported vendor.